Each time an executor model consults its advisor through the Claude API's beta advisor tool, the amount that the advisor produces can be limited. The limit covers the advisor's thinking and its text added together, measured for one call at a time. To set it, a developer places the optional `max_tokens` field inside the advisor tool definition, next to the advisor's `model`, as with this illustrative value:

```json
{"type": "advisor_20260301", "name": "advisor", "model": "claude-opus-5-5", "max_tokens": 4096}
```